A `tool_result` block, which carries a tool's output back to Claude, is the only right place for text the user would not expect Claude to trust. Two examples are a file that other people can edit and stored memory. A user message, by contrast, can hold a file the user does expect Claude to follow. This distinction applies when a Claude API application appends file content to a conversation instead of rewriting its system prompt, as it does to keep preserved thinking valid on models such as Claude Fable 5.2.